**Architecture review: a product-catalog assistant proposed for Claude Models on Google Cloud (Google managed)**

The proposal describes an assistant that reads product photos and supplier manuals. Reviewers compared each design element with what the Google-operated offering on Agent Platform supports.

*Photos passed by link, manuals uploaded once and reused.* Both need rework. URL sources for images and documents are unsupported here, and so is the Files API.

*Dozens of photos per request.* The draft budgets only for tokens. Claude 4.6 and later models and Claude Mythos Preview have a 1M-token context window on this offering, and other Claude models have 200k tokens. Agent Platform separately caps a request payload at 30 MB, and many images or large documents might hit that cap before the token limit. The design should track both.

*Code execution to total prices, web fetch to read supplier sites.* Neither server-side tool is available. The third unsupported server-side tool is advisor.

*MCP connector to reach the inventory system.* It is unsupported, along with the other agent infrastructure features, Agent Skills and programmatic tool calling. Claude Managed Agents isn't supported either, which rules out the alternative in the draft's appendix.

*Nightly reprocessing through the Message Batches API.* That endpoint isn't offered. The Models API, Admin API, Compliance API, and Usage and Cost API are also absent, so the draft's spend dashboard can't draw on the Usage and Cost API.

*The `fallbacks` parameter on each request.* This parameter is server-side fallback, which the offering doesn't support. The client-side fallback pattern takes its place.